A ceramics teacher sees a Mastodon discussion in which beginners trade questions about cracked glazes. She has useful advice and also sells classes, and she does not want her answer to read as an advertisement dropped into someone else's conversation.

For this she can use `mastodon-community-reply-drafts`, one of the skills in the Claude marketplace plugin Mastodon Posts Skills - Automations.app, made by Automations.app. Its listing says the skill prepares respectful, useful Mastodon reply drafts for user-provided conversations, so she supplies the discussion herself and gets a draft reply to it. The skill is described as preserving context, avoiding unsolicited promotion and protecting participant privacy. Avoiding unsolicited promotion is the part that matches her concern, since nobody in the thread asked about classes. What the skill produces is a draft of the reply.